When employees bring questions that should be routed against a company's internal docs, an agent can handle that routing. In the Agent SDK workshop (anthropics/agent-sdk-workshop), the proposed build pairs the `classifier` and `researcher` sub-agents with two tool categories that the library already has, `knowledge` and `memory`, so no new tool is needed. The workshop calls this idea Internal help desk.